Derived files and bulky output shouldn't end up in the repo when a Claude app eval is committed. For an eval that `/claude-api build-eval` stored under `.claude/hillclimb/<flow>/`, the items to exclude are the transcript directories, the generated HTML report, `state.json` and the `trajectory/` directory. The exclusion is written into `.gitignore`:

```
**/traces/
report.html
state.json
trajectory/
```